Claude Sonnet 5 answered 25 aggregate questions about a 1,862-row public CSV in two ways in an Anthropic test. The questions covered sums, filtered counts, group-bys and a date filter, and prompt caching was not used in either approach. With the table pasted in, at about 91,000 input tokens per request, it got 7 of 25 right for $5.01. With the file uploaded through the Files API and queried with code execution, it got all 25 right for $0.40, roughly a twelfth of the cost. Claude Opus 5 followed the same pattern.